**Preventing budget-halted Code sessions from restarting**

From version 20.10192.0, Claude Desktop on 3P can resume a Code session on its own after the token budget resets, and there are two ways to hold that back. An individual user opts out on the card reporting the limit by unchecking **Auto-continue when limits reset**, which affects every one of their Code sessions on that device until they check it again. For an organization-wide unchecked starting state, the administrator adds a key to Claude Code managed settings on users' devices: `autoContinueAtUsageLimit` with the value `false`.